**`betafallback.WithBetaFallbackState(state)` omitted in Go**

`betafallback.WithBetaFallbackState(state)` passes a `BetaFallbackState` to the Go SDK's client-side refusal fallback middleware (beta), which retries refused Claude requests on listed models. Leave it out and every request starts at the model that you requested, whatever fallback took over earlier. Go logs nothing about the missing state. The Python, TypeScript, C#, Java, PHP, and Ruby SDKs reset to the requested model in the same way, but each of them logs one warning.